A non-lawyer looking for a licensed attorney, solicitor, barrister or other authorised legal professional before signing a Data Processing Agreement is advised to begin with a professional regulator's referral service, described as the fastest starting point. In the US that means the state bar; in England & Wales, the SRA or Bar Standards Board; in Scotland, Northern Ireland, Ireland, Canada and Australia, the Law Society; and otherwise the local equivalent. The advice comes from the signing gate of Anthropic's `dpa-review` skill in the claude-for-legal repository.